For a complex diagram or interactive chart generated inline by Claude, the choice of model affects the result, and a more intelligent model is the recommended pick. These inline outputs are custom visuals, a beta feature available on web and desktop in both chat and Cowork. The model that performs best at visualization tasks is Opus.